A developer building a multiagent session on Claude Managed Agents (beta) may want a delegated subagent to ask a stronger model for advice. The `advisor` setting in the `multiagent` block doesn't provide that, because consultations can come only from the primary thread. An agent that looks for this model with `list_agents` won't find it, and a follow-up message through `send_to_agent` can't be addressed to it. Both facts follow from its role: the advisor isn't counted among the agent's subagents.